**`--assignee-object-id` in the Claude CMEK role assignment on Azure**

`--assignee-object-id` tells `az role assignment create` who receives access to your Azure Key Vault key. When setting up a customer-managed encryption key (CMEK) for Claude Platform or Claude Enterprise, its value is the `id` of Anthropic's service principal. That field appears in the output of the Azure CLI command that creates the principal:

```bash
az ad sp create --id 8635ae1a-3e5d-44e8-a4ed-e0f614466f87
```

Should the command exit with an "already exists" error, read the `id` this way:

```bash
az ad sp show --id 8635ae1a-3e5d-44e8-a4ed-e0f614466f87 --query id -o tsv
```